**How do I stop agent tokens from naming the person who opened the session? Our MCP tools don't use that information. We host Claude Managed Agents ourselves.**

Set `agent_identity.actor.enabled` (`CMA_AGENT_IDENTITY__ACTOR__ENABLED`) to `false`. Its default is `true`, which makes the server add two claims to the token of a tool call. `actor_sub` is the subject of the caller that created the session. `actor_iss` is the `issuer_url` of the `auth.issuers` entry, meaning the OpenID Connect issuer, that the caller signed in through. With `false`, the server omits both.

Should you later keep the claims, treat them as identifying the session's creator only. Neither one means that the caller approved the tool call, so a tool shouldn't read them as consent.